**Before I start backing out our self-hosted Claude Managed Agents upgrade, what should I stash somewhere safe? We have one Kubernetes install and one Docker Compose install.**

Save the new release's configuration, because repeating the upgrade later overwrites it.

On Kubernetes, copy the new release's values files. Then put the old server values file and each old sandbox values file in the top directory of the old release's archive.

On Docker Compose, copy `.env` and `compose.config.yaml` from the new Compose directory. Take extra care with these two, since they might hold your only copy of a secret. Your rollback edits go into the files with the same names in the old Compose directory, where the stack ran before the upgrade.